**Q: Some of our MCP event subscriptions go days without firing. Won't my stored cursor get so old that the upstream no longer retains it?**

The MCP Events extension (SEP-3415, created 2026-10-05) advances the cursor during quiet periods so that it stays inside the upstream's retention window. Each delivery mode has a carrier:

- **Poll:** every response carries `cursor`, including when `events` is empty.
- **Push:** the heartbeat carries `cursor`.
- **Webhook:** each `events/subscribe` refresh response carries `cursor`.

All three values are safe to persist, and your client stores them exactly as it would a cursor from a delivered event. The webhook value is the same watermark as in delivery payloads and is never ahead of unacknowledged events.